After a weekend outage, the event collector at an airline catering company has to work through a backlog of Claude organization events. Its author guesses at "done" by comparing the latest timestamp with the server clock, and the guess is unreliable.

The Activity Feed of the Claude Compliance API gives an explicit signal. A cursor is the ID marking where a read resumes, and catching up works as follows:

1. Request pages going forward from the saved cursor with `before_id`.
2. Continue while responses report that `has_more` is `true`.
3. Stop at the response where `has_more` is `false`. The collector has now reached the present.
4. Take the `first_id` of that final response as the cursor for the next incremental read.

No clock comparison is involved. New events become queryable within 1 minute of occurring, so something that happened seconds ago may only show up on a later read.